# Streaming a turn through the SDK message thread helper

Message threads are a beta feature of the Claude Messages API, enabled by the header `message-threads-2026-08-12`. A thread holds a conversation on the server for a short time, so later requests carry only the new messages. Anthropic's SDKs wrap the feature in a helper object, written `thread` below, which can stream a turn.

A streamed turn has two steps: starting the stream and collecting the finished response.

| SDK | Start the stream | Get the finished response |
| --- | --- | --- |
| Python | `thread.stream(...)` | `stream.get_final_message()` |
| TypeScript | `thread.stream(...)` | `stream.finalMessage()` |
| Ruby | `thread.stream(...)` | `stream.accumulated_message` |
| C# | `thread.SendStreaming(...)` | `thread.LastMessage` |
| Go | `thread.SendStreaming(ctx, params)` | `thread.LastMessage()` |
| Java | `thread.sendStreaming(...)` | `thread.lastMessage()` |
| PHP | `$thread->sendStream(...)` | `$thread->lastMessage()` |

Python, TypeScript and Ruby read the result from the stream object, while the other four languages read it from the thread. C# differs in timing as well: the request leaves the client only once your code begins reading the stream.

The helper records the response at the moment the stream reaches `message_stop`, which is why a stream should be consumed to its end. Code that quits early has to end the stream, so that the thread is free for the following turn. Python does this by leaving the `with` block. TypeScript leaves the loop or calls `abort()`. Go calls `Close`, and Java, Ruby and PHP call `close()`. C# disposes of the enumerator, which happens on leaving `await foreach`.

Refusals need separate handling in C#, Go, Java and PHP. After a refused turn, the last-message accessor in those SDKs continues to return the response of the previous turn, and it returns nothing if the refused turn was the first one. The refusal itself is visible in the stream's events, so look for it there.